**Encrypting Anthropic-stored Claude Science content under your own key**

Published skills, model-call logs of what members discuss with Claude, and session transcripts (the last only for Enterprise organizations that have enabled the Compliance API) are content Anthropic stores from the Claude Science desktop app. An organization can have that stored content encrypted under its own key by using customer-managed encryption keys, abbreviated CMEK, and doing so doesn't prevent it from turning on Claude Science. Access to the standalone app ended December 16, 2026, or January 8, 2027 on Enterprise.